Enterprise search, included in the Claude Team plan, is a dedicated search project for unified knowledge access. It arrives pre-configured with optimized search instructions and is provisioned automatically for all members of the organization. Its searches span Slack, Microsoft 365 and custom connectors. Despite the name, it comes with Standard seats on the Team plan.